**Q: I assumed that once the OpenShell gateway container was up on my Mac, I could just point a CLI on the Mac at it. Is that how the openshell-policy quickstart works?**

No. In the openshell-policy quickstart from Anthropic's claude-quickstarts repository, the gateway container lives on the network of Docker Desktop's Linux VM, and nothing on the Mac itself can reach that network. The quickstart therefore puts its tools in an ops container beside the gateway: the NVIDIA OpenShell CLI, the prover (`openshell-prover`, the solver that checks a policy against its ceiling), the `ant` CLI and agentpolicy, the project's own code. You run any command there with `scripts/ops <command>`, and the repository is mounted inside at its own path. For example:

```sh
scripts/ops openshell status
```